A technical writer gives Claude a long job in Slack, rewriting a whole set of setup guides, and wonders where the work will be when she comes back to it tomorrow. She has been planning to ask for everything in one delivery at the very end.

With Claude Tag, which is Claude in Slack, long-running work should include a durable home for the deliverable in its definition of done, the end condition written into the task. There are three typical ways: Claude posts the file to the thread, pushes the branch, or opens the draft pull request. It should do this as it goes.

Her task now reads:

```text
@Claude rewrite the setup guides. Push the branch and open a draft pull request as you go. Done when all guides are in that pull request for my review.
```